**Can I kick off the full eval of my Claude app before lunch and have results by the time I'm back? My gut says yes.**

Leave your gut out of it and measure. Run a pilot of M cases through the eval runner, time it from start to finish, and scale that time to the full set of N cases:

```
(pilot wall-clock) × (N cases / M pilot cases)
```

Say the pilot covered 8 cases in 6 minutes and the full set has 60 cases. The projection is 6 × (60 / 8) = 45 minutes. Time the pilot end-to-end rather than timing one piece of it, because the end-to-end figure is the one that gets scaled. Intuition is never the basis for this number.